**Who does what: Azure and Anthropic in Claude in Microsoft Foundry**

A customer of Claude in Microsoft Foundry deals with two companies' systems, and the boundary between them falls in a different place for money, for operations, and for data.

On the commercial side the customer faces Azure. Endpoints and authentication are Azure-native, usage is metered in Claude Consumption Units and paid through the Azure Marketplace, and cost management happens in the Azure subscription.

Operations belong to Anthropic. Each deployment is configured with a hosting option, Hosted on Azure or Hosted on Anthropic, and those names describe the infrastructure underneath. They do not name the operator, because the inference service is Anthropic-operated in both cases.

Data is split by kind. For a deployment hosted on Azure, prompts and completions are processed by Anthropic on Azure infrastructure. Retained content is stored there as well, a category that includes whatever Anthropic's safety systems flag for Anthropic to review. Operational data is handled separately: records containing neither prompts nor completions are kept on Anthropic's systems outside Azure. Safety classifier scores, identifiers, and usage and billing data are examples. Describing an Azure-hosted deployment as keeping everything in Azure is therefore inaccurate.

The legal arrangement reflects this structure. Anthropic acts as an independent processor for Microsoft and provides its own safety and data commitments. Paying through Azure does not remove Anthropic's terms, since customers using Claude through Foundry are subject to the data use terms at https://www.anthropic.com/legal. A customer with data retention or HIPAA requirements should review the data handling rules for Claude in Microsoft Foundry first and send data only afterward.